**When a homemade pause tool collides with the built-in one**

An agent has a custom tool of its own for pausing, defined under the name `wait`. When the team moves to async tools on the Claude API, with a model that supports them, that tool can't stand in for what the feature needs, and it can't sit beside it either: `tools` isn't allowed to hold both. The way forward is to rename the custom tool, for instance to `pause_job`, and declare the real wait tool, whose type is `wait_20261101` and whose name is `wait`.